Amazon Q in Connect, Amazon Connect's Claude-powered assistant, addresses what Anthropic's case study calls two fundamental challenges in customer service. One is helping agents handle complex support requests efficiently while maintaining quality. The other is giving end-customers immediate answers without long wait times. The case study describes support teams under mounting pressure, with agents spending significant time searching through documentation and disparate applications while customers wait for answers.